Verification of a Claude Enterprise MCP tunnel on Docker Compose pairs an action in claude.ai with a check on the Linux host. First, a member of the organization asks Claude to use a tool from the tunnel's connector, which sends a real call toward your MCP server. Afterward, the engineer opens the log of `mcp-proxy`, the tunnel stack's proxy service, and reads how that server responded:

```bash
docker compose logs --since 2m mcp-proxy | grep "request completed"
```

The second half depends on the first, because the engineer is looking for the line that the member's call produced.